**Q: Our team has built up a large library of skills. How do we attach them to a Claude Managed Agents agent, and is there a ceiling on how many one agent can carry?**

Use the `skills` field on the agent object, which is the persisted, versioned configuration that sessions reference by ID. That field is an array of skill references, and it takes a maximum of 500. If your library holds more than 500 skills, a single agent cannot reference all of them, so you will need to choose which ones it gets. The array is a top-level field alongside `name` and `model`, and it is optional: an agent that needs no skills can omit it.